`ANTHROPIC_IDENTITY_TOKEN_FILE` holds the path of the projected service account token in a Kubernetes pod that uses Claude Workload Identity Federation (WIF). Three ID variables accompany it, naming the federation rule, the organization and the Anthropic service account. A fifth variable, `ANTHROPIC_WORKSPACE_ID`, is required when the federation rule covers multiple workspaces.

```yaml
env:
  - name: ANTHROPIC_IDENTITY_TOKEN_FILE
    value: /var/run/secrets/anthropic.com/token
  - name: ANTHROPIC_FEDERATION_RULE_ID
    value: fdrl_...
  - name: ANTHROPIC_ORGANIZATION_ID
    value: 00000000-0000-0000-0000-000000000000
  - name: ANTHROPIC_SERVICE_ACCOUNT_ID
    value: svac_...
  - name: ANTHROPIC_WORKSPACE_ID
    value: wrkspc_...
```